An ordinary Messages API request, sent directly instead of inside a batch, is an alternative route for retrying refusals from a Claude Message Batch. A refusal here is a result with the stop reason `refusal`, produced when a safety classifier declines a request. A second batch on another model handles these retries, but batch processing is asynchronous and involves a wait. For a few refusals, direct requests to the other model work too and skip that wait.